Before a recruiting agency lets its staff handle offer letters through Claude, its systems administrator wants to know which actions could produce, alter or send out paperwork, as opposed to only looking at it.

The Claude Marketplace listing for the PandaDoc connector, which creates, sends and tracks documents for signature from a Claude conversation, publishes its tools. Five of them create, change or send documents:

```
pandadoc_documents_create
pandadoc_documents_create_from_markdown
pandadoc_documents_update
pandadoc_documents_send
pandadoc_documents_status_change
```

Going by the names, two tools create a document, one of them from Markdown text. `pandadoc_documents_update` changes a document, `pandadoc_documents_send` sends it, and `pandadoc_documents_status_change` changes its status. These five are the part of the PandaDoc tool list that answers the administrator's question; the other six listed tools get, list or search documents.